Priya runs a support-ticket agent on the Claude API. Her finance lead wants a cheaper setup, and she has been swapping model names by gut feel. A model-and-effort ladder replaces the guessing. `effort` scales how many thinking and tool-use tokens a model spends without changing which model runs, so it is stepped down before the model is.

The Claude Cookbook guide "Cost Optimization on the Claude API" (August 9, 2026) runs one eval against each rung in order: Opus at high, medium and low effort, Sonnet at high, medium and low, then Haiku. For every rung Priya records the pass rate, the number of requests and the cost per task. She keeps the cheapest combination that still clears her quality bar. She takes the savings from caching, batching, token management and agent-loop efficiency before touching the model.